`$client->beta->messages->toolRunner(...)` creates the beta tool runner in Claude's PHP SDK, the helper that runs tools when Claude calls them and keeps the conversation going. It has one gap: streaming is not currently available with it. A `foreach` over the runner yields whole messages, and you read each one's `content`.

```php
$client = new Client();
// ...
$runner = $client->beta->messages->toolRunner(
    maxTokens: 1024,
    messages: [
        ['role' => 'user', 'content' => 'Search for information about the climate of San Francisco.'],
    ],
    model: Model::CLAUDE_OPUS_5_6,
    tools: [$searchDocuments],
);

foreach ($runner as $message) {
    // read $message->content
}
```

Here `$searchDocuments` is a tool defined earlier.